`inactive` is a value that a platform can read for a feature of Enterprise Frontier Safeguards (EFS) while checking a customer's user profile. If the feature is one the platform relies on, and the platform didn't remove the customer's EFS eligibility mark, the platform should ask its Anthropic account team. A customer who gets zero data retention (ZDR) instead of EFS falls under the rules for stopping ZDR.